A run plan for a billed Claude API latency test is a single line stating what will run, how many requests it will send, roughly how long it will take, and which credential variable and base URL it will use. It describes the run recommended once spending is approved, which is the cheapest one still capable of answering the latency question. A user who has already named a budget receives just this line.